All that the developer of a tide-table app for surfers received was one line, and she needs to tag that key for Claude from her terminal:

```text
projects/tide-app/locations/us-east5/keyRings/main-ring/cryptoKeys/claude-key
```

That line is the Google Cloud KMS key's full resource name, and it holds the project ID, location, key ring and key name. The only value she must fetch elsewhere is her Anthropic organization ID, in lowercase and without the `org_` prefix, from the Organization page of the Claude Console. Claude's customer-managed encryption keys (CMEK) feature fails verification for a key that lacks this organization label. The gcloud CLI adds it:

```bash
gcloud kms keys update claude-key \
  --project=tide-app \
  --location=us-east5 \
  --keyring=main-ring \
  --update-labels=anthropic-org-<ORGANIZATION_UUID>=true
```

Labels that were already on the key stay in place. Granting Anthropic's service account access to the key comes next.